An engineering manager is reviewing a junior colleague's first draft of the notes Claude Code will use for their payments service. The draft is full of general advice about writing clean code, and she wants a clear standard to review it against.

The claude-md-improver skill, in the CLAUDE.md Management plugin of Anthropic's claude-plugins-official repository, names four key principles of a great CLAUDE.md, the file that carries project context for Claude Code:

- It is concise and human-readable.
- It has actionable commands that can be copy-pasted.
- It contains project-specific patterns, not generic advice.
- It records non-obvious gotchas and warnings.

Against that list, the draft fails the third principle. The manager can ask her colleague to drop the general advice, add the patterns particular to this service, write out exact commands, and note the quirks that the code does not make obvious.